Claude Docs has these text formatting shortcuts on Mac:

- Cmd+B applies bold.
- Cmd+I applies italic.
- Cmd+U applies underline.
- Cmd+Shift+S or Cmd+Shift+X applies strikethrough.
- Cmd+E applies code formatting.

Windows uses the same letters with Ctrl in place of Cmd, so bold becomes Ctrl+B, code becomes Ctrl+E, and strikethrough becomes Ctrl+Shift+S or Ctrl+Shift+X.